**Putting real clock times on a Cloud Storage failure**

At 09:00 on Tuesday, a request from a bike-repair chat assistant fails to land in the shop chain's Google Cloud Storage bucket. The engineer wants calendar times to work against.

Under Enterprise Frontier Safeguards (EFS, in beta), Anthropic retries a failed write of Sealed Safety Data, the encrypted record of prompts, responses, and model reasoning. On Google Cloud Storage, two deadlines count from the request itself:

- About 46 hours, here roughly 07:00 Thursday: the bucket must be restored by then, with each workspace kept on it, or the data can be lost.
- About 72 hours, here roughly 09:00 Friday: Anthropic has stopped retrying by then and deletes the data.

Deleted data can't be recovered by anybody, and it doesn't go to Anthropic-managed storage. The engineer should also tell the Anthropic account team right away.